**Claude for PowerPoint: parallel slide building**

Claude for PowerPoint builds slides in parallel. Anthropic announced the change in its Claude changelog under the title "Claude for PowerPoint now builds slides in parallel." Parallel building means that the product works on several slides at once. According to the announcement, the result is that a person using Claude for PowerPoint gets a full deck back sooner.